**Q: New Claude user here. I've been poking around the app on my phone trying to enable text-message codes at login. Where is it?**

You can only turn on Claude's two-step verification in a web browser, so switch to one:

1. Sign in at claude.ai.
2. Click your profile icon in the bottom-left corner and go to Settings > Account.
3. In the Two-step verification section, click "Set up" beside Text message codes.
4. Enter your phone number and click "Text me a code."
5. Type the six-digit code and click "Confirm."

A message beginning "Two-step verification is on" confirms success. This works on Free, Pro, Max, Ultra, and Team plans, but not in Enterprise-plan organizations or ones requiring single sign-on (SSO). Use a mobile number you expect to keep, since you can't sign in without its texts.